**Q: I've run plenty of sell-sides, and I expect the buyer-list skill in anthropics/financial-services just lumps all the PE funds into one bucket. Does it?**

A: It doesn't. The buyer-list skill in the Investment Banking plugin divides private-equity (PE) and financial buyers into three types. Platform investors are sponsors looking for a new platform in the sector, screened by fund size, sector focus and deal size range. Add-on buyers are sponsors with an existing portfolio company that could acquire the target as a bolt-on, and the skill calls for identifying the specific portfolio company and the synergy rationale. Growth equity applies to earlier-stage or high-growth targets, where the skill notes a minority versus majority preference.